Filters in the Usage and Cost Analytics API (beta) accept up to 100 values each. A query string writes them in bracket notation, as in `models[]=claude-opus-5-6`, and repeats the filter once for every value. Values of the same filter are joined with OR, while separate filters are joined with AND. The fragment below matches usage of either model:

```text
models[]=claude-opus-5-6&models[]=claude-sonnet-5
```